**Q: My agent calls the shell from four different places, each with its own print statement. How should I restructure this for a reliable record of Claude's bash tool activity?**

Collapse them into a single wrapper and route every command through it. The wrapper does two things: it records the command before execution, and it records the output once the command completes.

The order matters because of failures. In a Claude API bash tool integration, your application runs commands in one persistent bash session, and a command can hang or break that session. In that case the code that comes after execution may never be reached. Since the command was written down first, it still leaves a record, and you can see what was running when things stopped.